**My understanding is that in the Firecrawl plugin, scrape is for one page and crawl is for a whole site. Have I got that right?**

You have. In the Firecrawl plugin for Claude Code, the two commands differ in how much of the web they cover:

```
/firecrawl:scrape
/firecrawl:crawl
```

The first extracts a single webpage and gives it to you as clean markdown. The second crawls an entire website and extracts content from it. If you need the text of one article, scrape is the command to use; if you want content from across a whole documentation site, crawl is the one.